A forecast at a regional grocery chain changed between Monday and Thursday, and the planning lead needs to see what moved. She also has a stale range of cells to empty and a standard layout to put in place. She checks whether a finance plugin for Claude lists tools for such jobs.

Aleph, a Claude Marketplace plugin that connects Claude to live finance data, lists two version-comparison tools: `compare_spreadsheet_versions` and `compare_table_versions`. Going by the names, the first is for spreadsheets and the second is for tables. The same tool list includes `clear_spreadsheet_range`, whose name matches her stale cells, and `apply_template`, whose name matches her standard layout. It also has `copy_or_move_block`, named for copying or moving a block. Aleph's listing gives these tools by name only, without parameters.